To construct resource URIs for a Model Context Protocol (MCP) server, a client can start from a pattern such as `file:///{path}`, which follows RFC 6570, the format that MCP uses for URI templates. The server supplies such a pattern in every `ResourceTemplate` that it returns from `resources/templates/list`. Under schema version 2026-07-28, the pattern goes in the field named `uriTemplate`, which a template cannot omit.